One failing check is enough for Anthropic to refuse a JWT presented for Claude API access, because all matchers configured on a Workload Identity Federation rule have to pass. The rule can test the subject, either exactly (`system:serviceaccount:prod:worker`) or as a prefix with a trailing `*`. It can require an exact audience, require exact claim values from a map, or evaluate a Common Expression Language (CEL) expression. These checks are named `subject_prefix`, `audience`, `claims`, and `condition`, and a rule needs `subject_prefix`, `claims`, or `condition` at minimum.